A first-year graduate student has never worked on a binder project and hopes an automated workflow will teach him the field while producing designs. His supervisor doubts it is the right starting point.

The guide for Binder Gauntlet, Anthropic's Claude Code skill for de novo miniprotein binders in `anthropics/life-sciences`, supports the supervisor. It states plainly: "This guide does not teach protein design." Its readers are protein engineers, computational biologists and structural biologists in discovery groups who already know what a binder campaign involves and want to run the full design, screen and check loop with the reasoning written down. They should be able to read a protein structure and to interpret three kinds of prediction score: ipTM, pLDDT and interface predicted-aligned-error. They must also judge the result themselves, because a confident prediction does not prove that a design binds.